**Q: So the catalog refresh backs up my old product text first and leaves prices and stock alone?**

A: Yes on both counts. The `seo-ai-visibility` skill in Anthropic's Small Business plugin tells Claude to save the originals before the first write, as a CSV of the current values, always and with no exception. It also tells Claude never to touch price, inventory, variants or publish status, because the skill edits how products are described and nothing else. The skill's sample approval prompt for a batch states both safeguards to the owner:

```
Not touching: prices, inventory, variants, collections, publish status
Reversible: Yes — original values saved to catalog-backup-2026-07-27.csv
```